What is happening, what decision is needed, and what the agent thinks: a briefing organized around these three points has parts named Context, Ask and Recommendation, in that order. Participants in the Chief of Staff Agent breakout of anthropics/agent-sdk-workshop can require this layout by writing it into the agent's system prompt in `config.py` and then running the agent. The workshop calls this kind of prompt change adding output structure.